**Google Cloud customer here. There seem to be two ways to get Claude on it. Do prefix checks apply to just one?**

Both are covered. Prefix checks on thinking blocks are marked stable for Claude Models on Google Cloud (Anthropic managed) and for Claude Models on Google Cloud (Google managed). The check applies to requests that return thinking blocks to a model with preserved thinking, such as Claude Sonnet 5.5, and it compares the `system`, `tools` and messages before each block.

Five other platforms carry the same stable status: the Claude API, Claude Platform on AWS, Amazon Bedrock, Amazon Bedrock (bedrock-runtime), and Microsoft Foundry. That makes seven platform listings in total.